A visionOS 27 (beta) project that plans to reference Claude API files from inside an Apple `LanguageModelSession` will find no type or method for doing so. The gap comes from Apple's side of the design: the Foundation Models provider protocol has no representation for this feature, and features without one are not carried over. The unavailable feature is the Files API, and the Swift package that cannot expose it is Claude for Foundation Models, which is in beta.